The GitHub App installation in a connected GitHub organization determines which repositories Claude's GitHub App reaches. Because Claude accesses repositories through that App, the installation also limits what you can add to a Claude Tag Bundle, the object that grants repository access in Slack. Each added repository must be in a connected GitHub organization and be reached by the App there. This applies when you use the Claude Tag API, which is in beta and for Claude Enterprise organizations only.